`modelPricing` is a table that an administrator sets in an organization's Claude Code managed settings. It makes the cost figure in `/usage` use the organization's contracted rates in place of list price. While a table is in effect, the `Estimated cost` line carries the note `at your organization's configured rates`. The figure remains an estimate and is still not authoritative billing.